**Q: I'm a solo developer with a small startup idea. Someone said the Extended part of Code with Claude is meant for people like me. True? And what happens there?**

True. Extended is the second event that Anthropic added to Code with Claude, its developer event series, and it is just for independent developers and early-stage founders. The program has three parts: founder stories, builder deep-dives, and laptops-open workshops from Anthropic's Applied AI team. Its audience is narrower than that of the main Code with Claude event, which is designed for software developers, engineers and technical leaders building with AI.